# Permission rules in Claude Code: form and order

Claude Code gathers its tool controls in a settings object named `permissions`. The object sorts tool uses into three groups: those Claude may perform without asking, those that prompt, and those that are blocked. It also sets the permission mode that new sessions start in. User, project, local and managed settings files can all hold it, and it is unset by default.

The three groups correspond to three arrays, `allow`, `ask` and `deny`, which use a single rule format. A rule is either a bare tool name, `Tool`, or a tool name with a specifier in parentheses, `Tool(specifier)`.

| Rule | Matches |
| :- | :- |
| `Bash` | all Bash commands |
| `Bash(npm run *)` | commands that begin with `npm run` |
| `Read(./.env)` | reads of the `.env` file |
| `WebFetch(domain:example.com)` | fetch requests to example.com |

When several rules fit one tool use, the order of evaluation settles it. Claude Code checks `deny` first, `ask` second and `allow` last, and the first match decides. Specificity plays no part, so a bare `Bash` in `deny` wins over the narrower `Bash(npm run *)` in `allow`.

The middle array, `permissions.ask`, reaches beyond the other rules to the permission mode. A tool use that matches it prompts for confirmation even in `acceptEdits` or `bypassPermissions`, modes that would otherwise approve it. In `dontAsk` mode the match produces a denial in place of a prompt. An ask rule has exceptions: a `PermissionRequest` hook or a mod can allow the tool use without your approval, and with sandbox auto-allow, sandboxed commands can skip an ask rule that is a bare `Bash`.